# Bug write-up: a Go chat backend with a Stop button

The service used the Go SDK's helper for message threads, a beta feature of the Claude Messages API (header `message-threads-2026-08-12`) that stores a conversation server-side and continues it by response `id`. It streamed `claude-opus-5-5` replies with `thread.SendStreaming(ctx, params)`. The same call is `thread.stream(...)` in Python, TypeScript and Ruby, `thread.SendStreaming(...)` in C#, `thread.sendStreaming(...)` in Java and `$thread->sendStream(...)` in PHP.

**Defect 1: abandoned streams.** Pressing Stop made the handler return without ending the stream, so the thread wasn't released for the user's next message. The helper records a response upon reaching `message_stop`; code should either read that far or end the stream explicitly.

```go
stream := thread.SendStreaming(ctx, params)
defer stream.Close()
```

Teams on other SDKs end it differently: `close()` in Java, Ruby and PHP, leaving the `with` block in Python, leaving the loop or `abort()` in TypeScript, and disposing of the enumerator in C#.

**Defect 2: repeated answers.** The handler displayed `thread.LastMessage()` after each stream. When a turn was refused, users saw the preceding reply again, because that accessor returns the earlier turn's response after a refusal (nothing, if the refused turn was the first). The fix detects `stop_reason: "refusal"` in the stream's events. C#, Java and PHP need the same care.

**Logging added.** Each turn now logs two values. `thread.Messages()` returns the whole conversation, even though continue requests carry only the new messages. `thread.PreviousMessageID()` returns the response `id` that the upcoming turn continues from. Python and Ruby name these `thread.messages` and `thread.previous_message_id`; TypeScript uses `thread.messages` and `thread.previousMessageId`.